**Q: We standardize on GitHub Apps rather than OAuth apps. Will Claude Desktop's local GitHub connector accept one?**

It will. In Claude Desktop on third-party inference, the local connector (the built-in github-mcp-server that runs on the device) takes a GitHub App in place of an OAuth app. Put the GitHub App's client ID in the `clientId` field of the `managedMcpServers` entry:

```json
{
  "name": "GitHub",
  "server": "github",
  "clientId": "GITHUB_APP_CLIENT_ID"
}
```

Two things differ from an OAuth app. The permissions come from the app registration itself, so the entry's `scope` field is ignored, and you change access by editing the GitHub App. The app must also be installed where your users need access.